**Why a listening plugin costs no second permission run**

In Claude Code, a person's plugin that merely observes `tool.check`, or only makes verdicts stricter, triggers no extra run of the permission chain. An extra run follows only a suspected rewrite: a looser decision, or an unchanged decision carrying a different reason, rule or hook. The evidence is `next.trace`, whose tiers the engine pins. Any link that skipped `next` is compared with a deny. Because the engine batches neighbouring plugins in one worker under the first member's tier, a lower `prepend` entry is suspected along with `user` entries. This first-pass screening belongs to the sec-default mod.